A freelance developer, Tomás, works on two client projects in one afternoon. He starts Claude Code in the first project's folder and then moves the session into the second. He wants to know whether the second project's configuration applies at once or whether he has to leave the session and come back.

Since Claude Code 2.1.246, it applies at once. That release improved the `/cd` command so that the new directory's project settings, hooks, `.mcp.json` servers, skills and agents take effect right after the move. Before 2.1.246, they took effect only on `--resume`.

One step remains for Tomás: the servers listed in the new directory's `.mcp.json` still come up behind the usual approval prompt, so moving with `/cd` doesn't skip that approval.